# Choosing a method on the `$.ui.mount` handle

In a Claude Code mod test, `$.ui.mount` draws part of the mod's interface and returns a handle, called `ui` below. The right method depends on what the test needs to do next.

**Activate a button.** `ui.press({ key: 'more' })` presses the `Button` whose key is `more`.

**Choose from a list.** `ui.select({ key: 'size', value: 'large' })` goes to the `Select` keyed `size` and picks the option whose value is `large`.

**Enter text and submit it.** `ui.input({ key: 'new-note', text: 'buy milk' })` types into the `Input` with that key, then presses Enter.

**Enter text without submitting.** Add `kind: 'change'` to the same call. If the field has `rows`, the text may contain `\n`.

**Check for one element.** `find` searches by key, as in `ui.find({ key: 'more' })`, or by type and text, as in `ui.find({ type: 'Text', text: 'Count: 2' })`. The result is the first match, shaped `{ type, props, children }`, and it is `undefined` when there is none. A regular expression works in place of the string.

**Inspect everything.** `ui.drawn()` returns the whole tree as it was last drawn.

**Confirm the hook kept what lies beneath it.** A `ui.render` hook passes the event on by calling `next(e)`, and it can include the returned content or drop it. The check depends on whether the test registers a `ui.render` stub, a function that answers in Claude Code's place:

| Test setup | How to check |
| :- | :- |
| No `ui.render` stub | `ui.keepsBeneath()` resolves to `true` if the drawing includes what `next(e)` returned, and `false` if the hook omitted it |
| A `ui.render` stub is registered | Use `find` to look for what the stub drew |

`keepsBeneath()` needs Claude Code v2.1.321 or later.

**Clean up.** `ui.unmount()` removes the drawing.